High-quality technical analysis, long context windows for processing detailed documents, and fast outputs are what legal use cases require, according to a LexisNexis executive quoted by Anthropic in August 2023. He also stressed the importance of partners that deliver data security and best-in-class training of large language models. For these reasons, he said, LexisNexis had chosen Claude 2 on Amazon Bedrock as an important part of its AI strategy. The executive was Jeff Reihl, Executive Vice President & Chief Technology Officer at LexisNexis Legal & Professional.